**Q: If Claude writes my moderation rules as JSON, how do I catch made-up fields before they run?**

Validate the ruleset statically. The Claude Cookbook guide "Content policy enforcement with Claude" (published August 13, 2026) has Claude compile a written policy into JSON rules, and its Python helper code includes a checker:

```python
problems = validate_document(doc, schema, context_schema)
```

Here `doc` is the ruleset, `schema` is the extraction schema of content fields, and `context_schema` describes placement keys such as `state`. The function returns problems keyed by rule id. It catches invented fields (the misspelled `creative_has_disclamer`), values outside an enum (`"liquor"` for `ad_category`), and context keys such as `state` used inside a rule's `when` condition. `validate_document` ships with the notebook; it isn't an Anthropic SDK method.